**MCP, computer use, browser use: each one is a single entry that stands for many tools. Which thing do I mark for prompt caching in the Claude API?**

Mark the toolset entry. In all three cases `cache_control` belongs on the entry in your `tools` array, never on one of its members.

Where the cache breakpoint ends up differs slightly. An `mcp_toolset` entry expands into individual tools in an order that you don't control, so the API takes the marker from the entry and applies it to the last expanded tool. With the computer use and browser use toolsets, the breakpoint falls right after the toolset's definition.